An insurance quoting chatbot has a stream parser that fills in each content block by collecting its incremental pieces. One kind of block always ends up empty in the logs, and the handover details it should hold are missing.

That block is the `fallback` block of server-side fallback, the beta feature that retries a refused request on another model in the same call (header `server-side-fallback-2026-07-01`, on the Claude API and Claude Models on Google Cloud (Anthropic managed)). It has no deltas, so a parser waiting for `content_block_delta` events collects nothing.

Its three fields, `from`, `to` and `trigger`, arrive complete in the `content_block` of the `content_block_start` event. The `content_block_stop` event follows directly, so the parser should read the fields at the start event.